Marta maintains a build system whose scripts write caches and artifacts all over her workstation. Claude Code's sandbox keeps refusing those writes, yet she still wants limits on which hosts the scripts can contact.

The Claude Code setting `sandbox.filesystem.disabled` separates the two concerns. It is a Boolean that defaults to `false`, which keeps filesystem isolation on. Set to `true`, it makes Claude Code skip filesystem isolation and keep network isolation, so sandboxed commands get unrestricted read and write access to the host filesystem.

```json
{
  "sandbox": {
    "enabled": true,
    "filesystem": {
      "disabled": true
    }
  }
}
```

Marta puts this in `~/.claude/settings.json`, since the key has user or managed scope. One exception applies: while `CLAUDE_CODE_SUBPROCESS_ENV_SCRUB` is set to `1`, some filesystem limits remain in force. Because commands can then write anywhere she can, the key suits only workloads she trusts.